Two controls govern what Claude does to a firm's QuickBooks client books. First, the user sorts actions into those Claude may perform independently and those requiring the user's approval. Second, a full audit log keeps a record of completed work. Both controls are part of the Intuit Accountant Suite connector, which is listed in the Claude marketplace for accounting and bookkeeping firms.